**Server certificate renewal, step by step (Claude Enterprise MCP tunnel)**

Server certificate renewal for your own certificates on a Claude Enterprise MCP tunnel runs in this order:

1. Have your certificate authority (CA) issue a new `tls.crt` and `tls.key` that meet the server certificate requirements.
2. Run the server certificate check, and stop unless it passes.
3. Write both files to each install.
4. Read the `mcp-proxy` log to see that the proxy reloaded the certificate.

The check comes before any file reaches an install.